During a hackathon, a developer at a grocery delivery company wrote a small MCP server that looks up warehouse stock. It has no login at all, since only teammates ever ran it. Now the operations staff want Claude in claude.ai to use it from the company network.

An MCP tunnel in Claude Enterprise fits: an engineer deploys the tunnel stack, and the MCP servers are added as connectors. The server has to meet three conditions first. It must use the Streamable HTTP transport, it must require OAuth, and it must fit the limits for MCP servers.

The hackathon version fails the second condition, so the developer adds OAuth before putting it behind the tunnel. He also confirms the transport, switches to Streamable HTTP if the server uses something else, and compares the server against those limits.